Token use for the Claude bash tool has a fixed part and a variable part. The fixed part is the tool definition added to each request. The variable part depends on what the application returns to Claude after running a command. Three kinds of content consume these additional tokens: command output on stdout and stderr, error messages, and large file contents.